One invalid opening event is enough to leave a developer without a session in Claude Managed Agents (beta). The create request does not go through with only the valid events; it fails as a unit, and the session (the agent instance within an environment) never comes into existence. This is the all-or-nothing validation applied to the `initial_events` list on session creation.